An organization may want Claude Code users to sign in through its identity provider (IdP) while it uses the Anthropic API or a cloud provider behind that sign-in. The Claude Code deployment option that adds this layer is the Claude apps gateway. Because the gateway is self-hosted, the organization is the one that operates it.